**Approval requests that kept covering each other**

Several tasks were running at once in Viktor's Claude Code session while he restructured a logistics service. Halfway through reading a request to run a long shell command, he would see a newer request appear over it, and he had to find his place again afterwards.

Claude Code 2.1.287 (October 1, 2026) changed the order of waiting permission prompts, the dialogs in which Claude asks to use a tool. They began to show oldest first, so a new prompt no longer covers the one being read. Viktor answers the current prompt, and the next oldest follows.

One exception remains: prompts with a countdown still open on top. To see how many are waiting, he can use the count, such as "2 of 5", that version 2.1.286 (September 30, 2026) added for stacked permission requests.